# Comparing the `readwise_` and `reader_` Tools in the Readwise Plugin for Claude

The Readwise plugin in the Claude marketplace splits its 22 tools (the named operations Claude can call) into two unequal families. The `readwise_` family has six members and deals with Readwise highlights and the daily review. The `reader_` family has sixteen and deals with Reader documents, tags, highlights and exports.

| Kind of action | `readwise_` tool | `reader_` tool |
|---|---|---|
| Search | `readwise_search_highlights` | `reader_search_documents` |
| List | `readwise_list_highlights` | `reader_list_documents` |
| Create | `readwise_create_highlights` | `reader_create_document`, `reader_create_highlight` |

Three tools complete the smaller family: `readwise_update_highlight`, `readwise_delete_highlight` and `readwise_get_daily_review`. Of all 22 names, `readwise_delete_highlight` is the only one containing "delete".

On the Reader side, six tools handle documents themselves. Searching, listing and creating appear in the table. The remaining three are `reader_get_document_details`, `reader_move_documents` and `reader_bulk_edit_document_metadata`.

Highlights show up in both families, which makes the names easy to confuse. For highlights in Reader documents, the plugin offers `reader_get_document_highlights`, `reader_create_highlight` and `reader_set_highlight_notes`. The two creation tools differ in number as well as in prefix: `readwise_create_highlights` is plural, while `reader_create_highlight` is singular. Retrieval is named differently too, with "list" in `readwise_list_highlights` and "get" in `reader_get_document_highlights`.

The six document tools and three highlight tools make up nine of the sixteen `reader_` tools. The other seven cover tags and exports.